# Design note: a financial report analyst built on Claude

**Goal.** Analysts ask questions in plain English about company reports, investor slide decks and a SQL database. This note maps each component to a Claude Cookbook recipe from 2024.

**Dividing the work.** The design follows the orchestrator-workers pattern, published as a Cookbook recipe in December 2024. A central LLM delegates tasks dynamically to worker LLMs and then synthesizes their combined results. The closest worked example is "Using Haiku as a sub-agent" (March 2024), which analyzed financial reports by giving extraction to Haiku sub-agents and synthesis to Opus.

**Reading visual material.** Two March 2024 vision recipes apply. "Working with charts, graphs, and slide decks" extracts insights from presentations and figures, and "How to transcribe documents with Claude" turns unstructured text in images and PDFs into structured text.

**Querying the database.** The first version supplies the database schema as context, as in "How to make SQL queries with Claude" (March 2024). A later version can adopt "Text to SQL with Claude" (September 2024), which uses retrieval-augmented generation (RAG), chain-of-thought and self-improvement techniques.

**Searching many reports.** The Cookbook's LlamaIndex recipes (March 2024) cover two cases. With one index per company, `RouterQueryEngine` routes each query among the different indices. For a complex comparison, `SubQuestionQueryEngine` decomposes the query into sub-questions that span multiple documents.

**Alternatives.** The integration recipes from February and March 2024 also show RAG with Claude on the Pinecone vector database, on MongoDB and with LangChain v1 agents.